The blocks set by `SELF_HOSTED_AGENT_PROXY_BLOCK_DANGEROUS_CLOUD_CALLS` on Claude Code's self-hosted Agent Proxy are applied by Anthropic's check of each request. As a result, calls can start failing while the proxy's version stays the same. This happens if Anthropic adds calls to a type that you block, or adds a type while you use `all`. To keep a fixed set of types, list them by name, such as `secrets,credentials`.